**Embedding eval data in a script block safely**

Model output and case text can contain angle brackets, and a custom page for a `claude-api` skill eval or hillclimb has to keep them from being read as markup. If the data travels as JSON inside a `<script>` block, two steps apply. At build time, every `<` in the JSON is replaced by the escape `\u003c`. At display time, values are assigned through `textContent`; `innerHTML` is never used for them.

```js
// in the generating script
const json = JSON.stringify(data).replace(/</g, "\\u003c");

// in the page
cell.textContent = value;
```